"Is this meant for a business like mine?" Mei-Ling, a massage therapist with a two-room studio, asked her neighbor, who repairs bicycles. Both were looking for custom printing and had come across the VistaPrint plugin in the Claude marketplace.

VistaPrint's listing names three kinds of business outright: Food & Beverage; Health, Wellness and Beauty; and Retail. Mei-Ling's studio fits the second of these. The bicycle mechanic is less obviously in a named group, but the wording leaves the list open. It reads, "Whether your business is Food & Beverage, Health, Wellness and Beauty, Retail, or something else, VistaPrint can help you," and goes on to event signage, gifts and custom apparel.

By VistaPrint's account, then, the three sectors are examples and other trades are served too. Either neighbor can use "Add to Claude" on claude.com/marketplace/plugins/vistaprint to get the plugin.